**Plain text document block with `context` (Claude API citations)**

A plain text document block passes raw text to Claude so that the Claude API can return citations to it. The block's `type` is `"document"`. Its `source` object has `type` set to `"text"`, `media_type` set to `"text/plain"`, and the text itself in `data`. Three more keys complete the block: `title` names the document, `context` holds a note Claude can use but not cite, and `citations` turns the feature on. In Python:

```python
{
    "type": "document",
    "source": {"type": "text", "media_type": "text/plain", "data": "<document text>"},
    "title": "Loyalty Program Details",
    "context": "<note about the document>",
    "citations": {"enabled": True},
}
```